**The workspace picker and new tunnels**

The workspace picker in the Claude Console sidebar sets which workspace a new MCP tunnel belongs to. Tunnels are workspace-scoped, so whichever workspace is selected when you create one on the **MCP tunnels** page becomes its workspace. The page is at `platform.claude.com/workspaces/default/resources/mcp-tunnels`. MCP tunnels route traffic to MCP servers in your private network and are in research preview on Claude Platform.